While checking a draft, a sector specialist asks where the numbers on market size and rivals were taken from. The report was built with the initiating-coverage skill from Anthropic's anthropics/financial-services repository, and its Task 4 (Chart Generation) traces four required charts to two parts of the Task 1 company research document.

chart_15 Market Size Evolution uses the part titled Market Opportunity (TAM), where TAM means total addressable market. The other three share one origin, the part titled Competitive Landscape: chart_16 Competitive Positioning, chart_17 Market Share and chart_18 Competitive Benchmarking.

To verify a market share figure, the specialist opens Competitive Landscape; to verify market size, she opens Market Opportunity (TAM). Task 4's checklist matches this mapping, asking before work begins whether the competitive landscape is mapped for charts 16, 17 and 18 and whether TAM sizing is completed for chart 15.